`egressProxyUrl`, the Claude Desktop on 3P key that routes app and agent traffic through an HTTP proxy, leaves six kinds of traffic unproxied: the workspace VM on Linux, EDR (endpoint detection and response) sensors, credential and header helper scripts, update downloads, the OS identity broker and the system browser. The same exclusions apply to `egressProxyPacUrl`, the key that points to a proxy auto-config (PAC) file, because anything that skips the fixed proxy skips the PAC file as well.